Keeping the environment key away from the agent follows from how limited the agent's tools are in the Cloudflare Worker demo of anthropics/claude-quickstarts. With a stubbed bash and a filesystem that is just a `Map`, the agent has no way to read it. Only developer-written code, the Worker and the Durable Object, holds the key. The README's discussion of key placement adds that this design involves no org API key.